An interactive fiction game lets players continue one story with Claude for weeks. To keep requests from growing too large, its developer wrote a function that deletes the oldest chapters whenever the history looks long, and players complain that early characters vanish.

The underlying limit is the context window, which on the Claude API holds the conversation history plus the new output Claude generates. As a conversation grows, it eventually approaches that limit, even at 1M tokens, the size most Claude models have. For long-running conversations like this game, and for agentic workflows, server-side compaction is the primary strategy for context management on the Claude API. It is the feature this developer should turn to first, ahead of maintaining a home-made trimming function in the game's own code.